References are the files in a Claude Cowork skill that teach Claude what "good" looks like for the kind of work the skill covers. A skill is a reusable playbook folder that Claude follows when a task matches it. Its references can be examples of good output, style guides, clause libraries, or the past work someone would hand a new teammate as the bar to match.